**Q: Does Claude get to see my Voltn token?**

Not according to the Voltn connector's listing in the Claude marketplace. It states that the Voltn access token stays on the server and is never exposed to the AI. The connector links Claude to Voltn, a European file sharing and collaboration platform, and each user signs in with their own Voltn account through OAuth. Claude can then search, read, organize and share files through the connector, while the access token itself, by the listing's account, remains on the server side.